**The "Update" label on a custom Claude for Android widget**

"Update" on a custom Claude for Android widget means that the old version keeps running until the user updates it. Changes usually install by themselves, but the option to update appears in two cases. One is a widget that has a scheduled task. The other is a change requested on another device for a widget that uses a connected app or Claude, or that sends the user's text to a website. A new version that needs more access asks before updating. Custom widgets are in beta on the Pro, Max, and Ultra plans.